**Live view of delegated work**

Consider a coordinator agent that hands a code review to a subagent, and a UI panel meant to show the reviewer's words as they form. Turning on previews for the session-level stream of Claude Managed Agents (beta) will not fill that panel, because that stream previews the primary thread alone. The panel needs a second connection, attached to the reviewer's thread and opted in through the `event_deltas[]` query parameter. That connection is the subagent's session thread stream, whose path ends in `/threads/{thread_id}/stream`.